**Where to look up each audience before requesting tokens**

When you ask your identity provider for JWTs for the Linked billing beta, two settings supply the audience values. For the token that goes to federation for the Claude API, read your federation rule, and use `https://api.anthropic.com` if its audience is blank. For the client assertion that goes to `auth.claude.com`, only a single audience is allowed. Open your app's **Client authentication** tab and copy the value labeled **Expected audience**.